Some users may want Claude to wait for a long MCP server job to finish before doing anything else. Under the MCP tasks public beta announced on Nov 6, 2026, Claude Code moves a tool call to the background right away when the server runs it as a task. To make Claude wait instead, the user sets CLAUDE_CODE_DISABLE_MCP_TASK_BACKGROUND:

```
CLAUDE_CODE_DISABLE_MCP_TASK_BACKGROUND
```